Leaving the stream at the first sign of idleness is a mistake in a PHP client for Claude Managed Agents, because one kind of idle state is the session waiting for your answer. In that case the client stays on the stream and responds to each call when its own event comes through. The case is recognizable as a `session.status_idle` event with the stop reason type `requires_action`. For all other idle stop reasons, break out and then call `$stream->close()`.

```php
if ($event->type === 'session.status_idle' && $event->stopReason->type !== 'requires_action') {
    break;
}
```